While onboarding new engineers, a tech lead named Hana gets the same question twice: why does the Model Context Protocol (MCP) have one type for a tool call and another type for the data inside it? She wants a short, accurate answer.

The explanation lies in SEP-1319, an MCP proposal created on 2025-08-08 that now has Final status. It restructured the specification so that the payload of a request, such as the one carried by `CallToolRequest`, is an independent definition. The RPC (remote procedure call) method definition then points to that model instead of spelling it out. Hana can tell her engineers that the data and the remote procedure that transports it are described separately on purpose, with the aim of a clearer, more modular and more maintainable specification. For exact requirements she should send them to the current specification, because the SEP is a historical record.